One copy may outlive the cleanup after an MCP tunnel compromise in Claude Enterprise, and only when your security team needs evidence: it goes to encrypted offline storage before anything is erased, and it stays there. Every other backup is removed once no install relies on the certificate authority (CA). A CA that you deployed yourself is removed as well. Targeting the affected install's cluster context, name and directory, this deletion of the stored credentials prevents the old CA from being picked up by the next install.